A developer at a podcast network wants warnings about her transcription agents to stand out in a crowded inbox. Her idea is a friendly sender label such as `Agent Alerts <cma-server@example.com>`.

Self-hosted Claude Managed Agents doesn't allow that form. The sender of its risk detection emails, which report new high-risk sessions and paused agents, is set by `mail.from` (environment variable `CMA_MAIL__FROM`). It takes the address alone and can't include a display name.

She can still get a recognizable sender by choosing a descriptive address:

```yaml
mail:
  host: smtp.example.com
  from: agent-alerts@example.com
  recipients:
    - alerts@example.com
```

`mail.from` is required and has no default. With `mail.host` and `mail.recipients` filled in and `mail.from` missing, the server won't start. On Docker Compose and Kubernetes, the value goes in the settings file, followed by a server restart.